Ten Access Transparency events from the Activity Feed, each with a valid inclusion proof, confirm that those ten are in the organization's transparency log (beta, Anthropic's Compliance API). They leave open whether the log holds an eleventh entry that the feed did not list, because each proof concerns only an event that was served. Answering that requires reading the full set of committed events straight from the log. Every leaf, or log entry, is contained in the log's entry bundles.